Agent Skills, code execution, the Claude Console and direct Anthropic support are four gains of migrating from Amazon Bedrock to Claude Platform on AWS, the Anthropic-operated service accessed through an AWS account. Agent Skills handle document generation in PowerPoint, Excel, Word and PDF formats. Code execution runs in a sandbox that Anthropic manages. The Claude Console gives visibility into quotas and provides usage analytics. Support comes directly from Anthropic.